**Plugin vs. skill in Claude Tag: same thing?**

Related, but not identical. Both are instructions that teach Claude how to use a tool or follow a process. A skill is the individual unit, and a plugin is a bundle of one or more skills. In Claude Tag you can set them in four places: on the **Skills and plugins** tab under **Claude's access**, inside a bundle, in a skills repository, or on a channel's Configure page. Together with connectors, plugins determine what Claude is able to do in a scope. A connector gives Claude access to a system; a plugin teaches it how to work with that tool or carry out a process.